Lucas writes integration tests against a mock HTTP server for a Go service. He added a route ending in `/threads/{thread_id}/events/stream`, copying the pattern from the whole-run feed, and the mock never receives the request for a single strand's live feed.

The route is wrong. In the Anthropic Go SDK (anthropic-sdk-go), the beta method `client.Beta.Bedrock.Sessions.Threads.Events.StreamEvents` calls GET /v1/sessions/{session_id}/threads/{thread_id}/stream, without the `events` segment. The `/events/stream` ending belongs to the session-level method, which calls GET /v1/sessions/{session_id}/events/stream.

```go
// params is an anthropic.BetaBedrockSessionThreadEventStreamParams
stream := client.Beta.Bedrock.Sessions.Threads.Events.StreamEvents(ctx, threadID, params)
```

The thread method takes `threadID` as its positional ID. It returns `*ssestream.Stream[anthropic.BetaManagedAgentsStreamBedrockSessionThreadEventsUnion]` and no `error` value, so his service assigns the call to one variable. Renaming the mock route to end in `/threads/{thread_id}/stream` makes the test match.